One question helps decide how Claude should reach a Model Context Protocol (MCP) server: can the server have a public endpoint? When it can't, and you still need Claude to use it, set up an MCP tunnel, which is a path from Claude to a server in a private network. Developers on Claude Platform request access to the research preview, while Claude Enterprise organizations get access through their Anthropic account team.